A subtitle-cleanup service for film festivals is run by two organizations, each with its own Claude API key. A job that works with the first key fails with the second, returning HTTP 404 `not_found_error` and a message naming the model. The developer's workaround has been to try model names one after another until something answers.

Guessing is unnecessary, because the Claude API has a call that lists the models an organization can use:

```
GET /v1/models
```

Sent with the second organization's key, it shows which models that organization can call. If the job's model is absent from the list, the developer picks one that is present and copies the ID exactly. The 404 itself cannot settle the matter, since a model that does not exist and a model the organization cannot use return the same response. Retrying does not help either, as a 404 is not retryable.